A network-equipment maker has been approved by Anthropic after applying from its code-review vendor's link. One developer assumes that every Claude request through the tool is now exempt from data retention, including those sent under Anthropic's Cyber Verification Program. Two limits say otherwise. The data retention exemption lets Covered Models, the models that require data retention, run under the vendor's Legacy zero data retention (Legacy ZDR). It applies only if the vendor has Legacy ZDR and has completed its own steps with Anthropic, so the company's approval alone is not enough. The exemption also doesn't cover Cyber Verification Program requests. The developer should ask the vendor whether both of its conditions are met, and should treat the Cyber Verification Program requests as outside the exemption.